While adding her water utility's asset search service to Claude, Fatima expected a list of its available actions to appear. The list stayed empty. The service sits on a private network, and she wonders whether she mistyped something.

The step she reached is tool discovery in the Claude for Government connector wizard. A connector links Claude to a service's MCP server, and discovery tries to list the tools that server offers so an administrator can set policy on them. It runs from Fatima's own browser and is best-effort. Many servers cannot be reached this way, for example because they require authentication or are on a private network. She can continue to the next step and add the tools by name, an option that is always available.